A health-tech founder comparing language models asks what tipped the choice for another company that works with patient charts. For Carta Healthcare, according to Anthropic's case study, security was the deciding factor. Carta extracts answers for clinical registries from medical records, so it handles sensitive medical information, including protected health information, and that requires rigorous data privacy controls. Claude was available in Amazon Bedrock, and this gave Carta the confidence it needed in two respects: data privacy protections, and assurance that customer data wouldn't be used for model training. Carta went on to use Claude as the AI engine of its Lighthouse platform.